The S&P Global plugin in Anthropic's anthropics/financial-services GitHub repository is licensed under the Apache 2.0 License. Its README states that, unless required by applicable law or agreed to in writing, software under that license is distributed on an "AS IS" basis, without warranties or conditions of any kind, either express or implied. For the specific language governing permissions and limitations, the README refers readers to the License itself.